**Regulated posture in a Claude Enterprise rollout**

The regulated posture is the visibility choice for Claude Enterprise organizations that handle regulated data. Under it, the Compliance API, the record that carries conversation content, moves from optional to expected. The retention window is typically set organization-wide against regulatory and contractual obligations rather than the general data policy, and that call sits with the risk owner. The whole organization gets the regulated group's number. Whether the Compliance API meets a specific legal or regulatory requirement is for the company's legal and compliance owners to decide.